**Admin note: what you set up and control for connectors in Claude Tag channels**

Members of a Slack channel can have Claude work through two sources of access. Admins have a different role for each.

**Personal connectors.** These belong to individual members' claude.ai accounts. If your organization is on the Team plan, they are already on in channels and need no admin setup. On both Team and Enterprise plans, you manage what Claude holds for review, meaning the results it shows to the member before posting them. Go to `claude.ai/admin-settings/claude-tag`, and under **Claude's access** open the **Personal connectors** tab.

**Claude Tag connectors.** You attach these to a channel, and they continue to work alongside members' personal connectors. In each service they use the account you set up for Claude. All members of the channel get the same access through them, because Claude's reach is that account's reach and doesn't change with the person asking.

**A consequence to plan for.** A member's own permissions in a service don't narrow what a Claude Tag connector can do. Suppose the account you set up for Claude can open a planning document, and a member's account can't. When that member asks in the channel, Claude can still read the document and summarize it there. Before attaching a connector, compare what its account can open with who is in the channel.

Personal connectors behave differently on this point, since Claude works with the requesting member's permissions and reaches only what that member's account can reach.